Lena builds the status dashboard for her company's workplace-tools team. She wants the Rust backend to show every Slack workspace in the Claude setup, open one in detail, and save an edit.

The beta accessor `client.beta().organization().claude_tag().slack_workspaces()` in the Anthropic Rust SDK covers all three needs for Claude Tag Slack workspaces:

- For the overview, `list(SlackWorkspaceListParams)` calls `GET /v1/organizations/claude_tag/slack_workspaces` and returns `Page<BetaClaudeTagSlackWorkspace>`.
- For the detail view, `retrieve(SlackWorkspaceRetrieveParams)` calls `GET /v1/organizations/claude_tag/slack_workspaces/{id}`.
- For saving, `update(SlackWorkspaceUpdateParams)` sends a `POST` to that same `{id}` path.

Both `retrieve` and `update` return a single `BetaClaudeTagSlackWorkspace`, so one rendering function can handle the result of either call.

```rust
// params is a SlackWorkspaceListParams
let workspaces = client
    .beta()
    .organization()
    .claude_tag()
    .slack_workspaces()
    .list(params)
    .await;
```